**`repos_removed` is less dependable than `repo_ids_removed`**

`repos_removed` names the repositories that lost write access in a `github_access_changes` item of `ccr_agent_proxy_profile_updated`, the Activity Feed event for a Claude Tag Bundle change. Names can be out of date, so rely on GitHub IDs such as those in `repo_ids_removed`. Removed repositories appear only by ID in two cases:

* The change used the API, and your organization stores data outside the US.
* Your organization uses, might use, or couldn't be checked for a customer-managed encryption key.

The Claude Tag API is in beta and serves Claude Enterprise organizations only.